A Zoom bot that joins with an OBF (On-Behalf-Of) token can arrive too early, because this kind of token requires the authorizing user to be in the meeting. According to the bot-authentication reference of the partner-built Zoom plugin in anthropics/knowledge-work-plugins, Meeting SDK versions from v6.6.10 onward report this situation with a specific error code. When the bot attempts the join before that user has entered, the SDK returns `MEETING_FAIL_AUTHORIZED_USER_NOT_INMEETING`.